A customer support manager hears her developer colleagues talk about an AI teammate in the company chat and assumes it is only for programmers. She asks whether teams like hers have any place for it.

Anthropic's own usage suggests the scope is wider. On its webinar page "How Anthropic works with Claude Tag in Slack", Anthropic said that @Claude, also called Claude Tag, sat in its Slack channels across four areas: engineering, GTM (go-to-market), support, and data science. Support is named in that list alongside the technical groups. The same page said Anthropic had run on @Claude in Slack for the past year.

To see how it is used in those settings, the manager can watch the on-demand webinar, where the people who built and use Claude Tag show the channels it lives in and the prompts they use.